### A 403 on a Claude apps gateway session that logging in can't fix

Some failures on a Claude apps gateway session call for an administrator, not for `/login`. When the gateway, or the upstream service it sits in front of, answers a Claude Code request with HTTP 403, the request was refused, and authenticating again leaves that refusal in place. The person to contact is your gateway administrator, who can look the request up, and the text following `API Error:` holds the gateway's returned refusal. Claude Code labels this case `Gateway refused the request · signing in again won't change this — check with your gateway administrator`.